**AgentPhone and traditional telephony APIs compared**

A telephony API is a programming interface for sending messages or placing calls. AgentPhone, a connector in the Claude marketplace, sets itself apart from traditional APIs of this kind. The comparison below follows AgentPhone's own listing, so the description of both sides is the listing's claim.

| | Traditional telephony APIs | AgentPhone |
|---|---|---|
| Direction | One-way | Two-way conversation |
| Built for | Alerts and OTP (one-time passcode) codes | An agent reading an incoming text thread or handling a live call, understanding it and responding in context, as a person would |

Two capabilities carry the conversational design.

**Messaging.** AgentPhone both sends and receives, and it supports threads, replies, media and group chats. The messaging tools include `send_message`, `get_messages`, `get_conversation` and `list_conversations`.

**Calls.** A call can run in one of two ways. AgentPhone's built-in AI can hold the conversation, or the user's own webhook, a web address that receives events, can drive it. Full transcripts are provided as well. Among the call tools are `make_call`, `make_conversation_call`, `get_call` and `list_calls`.

What this adds up to, according to the listing, is that voice and messaging become a first-class channel for agents in two senses: communication and identity. It says agents can then reach customers, coordinate with people and run calls end to end.